**I'm tired of whitelisting sites one at a time for our Claude Enterprise org. Can I just open up the whole internet for code execution?**

Nearly the whole of it. Team and Enterprise owners can choose "All domains" as the network setting for code execution and file creation in Organization settings > Capabilities. Claude then has full internet access, with one exception: domains on Anthropic's legal blocklist stay out of reach. You get maximum flexibility for file creation and analysis tasks this way, but "All domains" is also the riskiest of the network options. Review the security considerations for code execution and file creation before you enable it.